Share count, current valuation method and vesting schedule are the three details that Anthropic's `human-resources` plugin recommends spelling out when an offer includes equity. The plugin, published in the `anthropics/knowledge-work-plugins` repository, groups them under the tip "Be specific about equity". That tip comes from its `/draft-offer` skill, the workflow for drafting an offer letter with compensation details and terms.